Dynamic workflows in Claude Code are scripts that coordinate many subagents, the delegated workers that each handle a task in their own context. There are two ways to use them. You can run a bundled workflow, or you can have Claude write one that runs many subagents and verifies their findings against each other.